**I already guard `m.capabilities` against `None` in my Python code. Once past that check, is everything nested inside guaranteed to be there?**

Not everything. In the Claude Models API, some entries within a model's `capabilities` object can themselves be `None`, and `context_management.compact_20260112` is one example. The outer guard tells you only that the `capabilities` object exists, so an entry like that one needs its own check before you use it. In the Python SDK, with `client` as your API client:

```python
m = client.models.retrieve("claude-opus-4-8")
if caps := m.capabilities:
    compact = caps.context_management.compact_20260112
    if compact is not None:
        print(compact)
```